**Flagged messages stay readable while the Safety Case is open, right?**

My plan is to fetch them lazily from the Safety Cases API, whenever a reviewer opens the case.

**Answer:** No, change that plan. A Safety Case lists messages that Anthropic flagged, and those messages expire on their own clock. In the Safety Cases API (beta, part of the Compliance API), each message read reports the expiry in `content_expires_at`. That timestamp falls no more than 28 days after the `created_at` of the message itself, so the count starts from the message and not from the case. Leaving the case open adds no time. The timestamp is also not a guarantee, because a message can become unreadable earlier. Have your job read and save every message as soon as the Safety Case arrives.